**Verifying apartment listing photos**

A rental site wonders whether some listing photos are synthetic and considers asking Claude Haiku 4.5 to sort real from fake. The verdicts could be wrong, because telling an AI-made picture from a genuine one is beyond what Claude can establish, whichever model is chosen. The site should not rely on Claude for this screening. Among the known limits of Claude vision, this one is called the AI-generated images limitation.